A curriculum coordinator keeps a register of every outside resource used in staff training, with columns for rights holder, year and license. He is adding the AI workshop materials that one of his teachers plans to use and needs the entries to be exact.

The materials come from AI Fluency for pK-12 Train the Trainer, a Claude Academy course that prepares educators to run an AI fluency session for colleagues. Its copyright notice reads 2026 and names two holders, Anthropic and the American Federation of Teachers. The course is released under the CC BY-NC-SA 4.0 license. His row should therefore list both organizations, the year 2026, and CC BY-NC-SA 4.0. The course's acknowledgments also credit the AI Fluency Framework, developed by Prof. Rick Dakan and Prof. Joseph Feller, as its basis.